An Anthropic API key typed into a Python file ends up in source control once that file is committed. To prevent that, a project built on the Anthropic Python SDK can move the key to a separate `.env` file containing the line below, where `my-anthropic-api-key` stands in for the real value. The package to use with that file is python-dotenv.

```bash
ANTHROPIC_API_KEY="my-anthropic-api-key"
```